# Flashcards: Claude's browser use tool

These cards review the scope, size, model support, and data handling of the browser use tool on Claude Platform, which lets Claude work with webpages in a browser that the developer's application runs.

**Card 1.** How many member tools (individual browser actions) does one `browser_toolset_20260801` entry provide by default?
*Twenty-seven. Examples are `screenshot`, `left_click`, `read_page`, and `navigate`.*

**Card 2.** What does enabling the optional members add?
*Four more member tools.*

**Card 3.** A task requires a whole desktop, not just webpages. Which tool applies?
*The computer use tool. Browser use is for tasks that stay inside webpages.*

**Card 4.** How do the two tools differ in what they work from?
*Computer use relies on screenshots and coordinates alone. Browser use has those and also the structure of the page.*

**Card 5.** Which Opus models support browser use?
*`claude-opus-5-6`, `claude-opus-5-5`, `claude-opus-5`, and `claude-opus-4-8`.*

**Card 6.** Which Sonnet and Haiku models support it?
*`claude-sonnet-5-6`, `claude-sonnet-5-5`, `claude-sonnet-5`, and `claude-haiku-5-5`.*

**Card 7.** Is browser use eligible for zero data retention (ZDR)?
*Yes, with restrictions that apply to Covered Models.*

**Card 8.** What is Anthropic's role in running actions and storing page content?
*Browser use is a client-side tool. Anthropic does not run the browser actions, and it does not retain page content beyond standard API handling.*